**After deleting a spend limit via the Claude API, I read `id` from the response to log what was removed. That's the field to use, right?**

It holds the right value, but it is deprecated, so switch to `spend_limit_id`. Deleting a limit through the Claude API's beta Spend Limits API returns a `SpendLimitDeleteResponse` object with these fields:

- `type`: `"spend_limit_deleted"`, which is also its default.
- `spend_limit_id`: a string, the ID of the deleted spend limit.
- `id`: a string, deprecated in favor of `spend_limit_id`.

The `id` field always carries the same value as `spend_limit_id`, so changing the field name in a logging call records the same ID.